**Why Claude started asking about each step again**

A task that had been running without interruptions can go back to requesting permission step by step when Claude repeatedly runs into blocked actions. A single block leads Claude to seek a safer route or to pause and ask you directly. The blocks come from the safety review in Claude Cowork's Auto mode ("Automatically approve"), which screens for problems such as prompt injection and data exfiltration. That review isn't infallible and may overlook risky actions, and it skips "Always allow" connector tools that aren't marked destructive.